**My preserved-thinking test on the Claude API shows zero drops. Are we clean?**

Possibly not. Look at how many thinking blocks each request actually replayed before you look at how many were dropped, and do it on every run. The prefix check verifies that the conversation before a replayed `thinking` block is unchanged, so it has work to do only when a block is sent back. Three situations give a meaningless zero: the first request of any conversation has nothing to replay, short turns may come back without a thinking block, and a harness that strips thinking leaves nothing to check. If your sample is made of those, pick longer multi-turn conversations that do carry thinking blocks.